New state laws, rulemaking and enforcement guidance keep moving the thresholds and definitions that determine when a privacy assessment is mandatory. Because of that drift, a Privacy Impact Assessment drafted with Anthropic's claude-for-legal privacy-legal plugin is meant to rest on pinpoint citations to the controlling statute, regulation or regulator guidance, with currency verified. Where the answer is unclear, Claude is told to mark the uncertainty instead of guessing. These instructions belong to the plugin's pia-generation skill.